**Q: Customer skipped the limit screen. Which cap governs us now?**

In Linked billing (beta, Claude API), where the customer's Claude organization pays for your app's usage, clicking **Continue without a limit** and confirming saves no new cap. It doesn't remove limits. What applies next depends on history:

- If the customer saved a cap for your app earlier, that cap stays in force.
- If they never saved one, their default cap applies.
- If your app isn't live yet, different rules for caps while testing apply.

The other path on the **Set a monthly spend limit** screen is to type an amount. That field starts empty and takes your app's monthly spend cap in whole US dollars.